Helen owns a subsidiary's Claude organization and accepted head office's invitation to share its company login. Days later nothing has changed, and she wonders whether her click registered.

A Claude organization merge, which links an organization to a parent organization that stores shared single sign-on (SSO) settings, completes only after an approval on each side. An Owner or Primary Owner of the invited organization accepts at claude.ai/settings/join-proposal, which Helen has done. An Owner or Admin of an organization already under the parent must also approve, either from Organization settings > Organization and access > Pending Organizations or from the link in the "Parent Organization Update: New Member Organization Proposed" email. She should ask head office to finish that step within the proposal's 14 days. If the person initiating the merge is also an Admin/Owner in the invited organization, only one approval is required.